`IP validation failed: <ip> is not a private address` appears in the proxy logs of an MCP tunnel on Claude Platform (research preview) when the upstream MCP server resolves outside the RFC1918 private ranges. Those ranges are `10.0.0.0/8`, `172.16.0.0/12` and `192.168.0.0/16`, and by default the proxy dials only addresses inside them. For a legitimate address, add the narrowest covering CIDR to `upstream.allowed_ips`. That setting replaces the RFC1918 default, so also list the private ranges your other upstream servers use.